After a Safety Case, Safety Notice or response file in an Amazon S3 Case bucket expires, or gets replaced or deleted, a noncurrent version lingers for up to a configured number of days. That same number sets how long Enterprise Frontier Safeguards (beta) keeps these files, and the default is 2,555 days. To keep them longer, choose the value while deploying the setup file for the bucket. CloudFormation names it `ReviewExpiryDays`, and Terraform names it `review_expiry_days`.